Labeling one request's OpenTelemetry tracing with a conversation ID needs no second `Anthropic(...)` constructor call in the Python SDK. Make a copy of the existing client with `with_options()`, set the ID on the copy, and send the message from it. Spread the current settings into the new dict, or they are lost, because the option is replaced as a whole.

```python
per_call = client.with_options(
    open_telemetry={**client.open_telemetry, "conversation_id": "conv_42"}
)
message = per_call.messages.create(
    model="claude-opus-5-6",
    max_tokens=1024,
    messages=[{"role": "user", "content": "Hello, Claude"}],
)
```

The ID goes under the key `conversation_id` in `open_telemetry`.